The consolidated dataset is the working file that the `data-consolidate` skill emits in the claude-for-manufacturing plugin, part of the anthropics/claude-plugins-official repository. Its contract makes it the default input: every data-dependent skill reads it rather than the raw sources. Three skills also open a raw export, namely `root-cause-capa`, `ncr-writeup` and `daily-production-report`. The contract states that both halves of this arrangement, the default and the three additional raw reads, are deliberate.